A gym chain's membership coordinator keeps getting small number questions from her director and larger ones from regional managers. She would like to type each one in plain English and have Claude work it through.

Anthropic's Data Analyst plugin, named `data` in the GitHub repository anthropics/knowledge-work-plugins, includes the `/analyze` skill for this. It answers data questions across the whole range, from a quick lookup to a full analysis to a formal report. The plugin is primarily designed for Cowork, Anthropic's agentic desktop application, and also works in Claude Code. She installs it with:

```
claude plugin marketplace add anthropics/knowledge-work-plugins
claude plugin install data@knowledge-work-plugins
```

The command takes the question as its argument, in the form `/analyze <natural language question>`, for example:

```
/analyze How many new users signed up in December?
```